An operations engineer notices that his team has piled up Postman environments over two years, and nobody remembers which are still in use. He wants to see them all, correct a couple, remove the leftovers and set up one more for an upcoming test.

For this kind of cleanup, the Postman connector for Claude includes five environment tools: createEnvironment, updateEnvironment, deleteEnvironment, getEnvironment and getAllEnvironments. Going by their names, getAllEnvironments fits the overview and getEnvironment fits inspecting a single one. Corrections map to updateEnvironment, removals to deleteEnvironment, and the new setup to createEnvironment. The connector's listing in the Claude marketplace names environments, alongside collections and workspaces, among the things users can prompt AI to automate work across with Postman's MCP server.